**Q: Can I give the privacy-legal plugin a whole roadmap instead of one feature at a time?**

Yes. The use-case-triage skill in Anthropic's claude-for-legal repository has a batch triage mode for when a user presents a feature list, roadmap or backlog. Claude is told to start with a summary table that numbers each activity and shows its classification along with the key condition or blocker. The four classifications are color-marked: 🟢 Proceed, 🟡 PIA required (privacy impact assessment), 🟠 DPIA mandatory (data protection impact assessment) and 🔴 Stop. In the template, a 🔴 Stop row carries the example blocker "Privacy policy conflict — purpose limitation." After the table, Claude expands each entry that was not classified as PROCEED.